**Is a totally blank Harness Changes panel a rendering bug? Scores for my `v3` appear normally in the claude-api skill's eval report, but that panel has nothing in it.**

It isn't a bug. That panel shows what you edited in a non-baseline variant and why, and it is built from change files in the variant directory. When they are absent, the report builder raises no error and simply leaves the panel empty. Your scores still appear because they come from `results.jsonl`, which is a separate file.

Add these to `v3/`:

- `change.md`, explaining what changed and why
- `change.patch`, a unified diff of the harness files you edited
- a `<name>.before.<ext>` + `<name>.<ext>` snapshot pair per edited file

Since no warning will ever fire, check for these files yourself whenever you add a variant.